Verifying a webhook delivery from Claude Managed Agents (beta) requires a signing secret, yet the Rust SDK's `verify` call has no parameter for one. Its arguments are the raw request body and the headers. The secret reaches the client when it is built: `Client::from_env()` takes it from the environment variable named `ANTHROPIC_WEBHOOK_SIGNING_KEY`.

```rust
// Set ANTHROPIC_WEBHOOK_SIGNING_KEY before calling Client::from_env()
client.beta().webhooks().verify(&body, &headers)?;
```